# The Concentriq LS plugin for Claude

Concentriq LS is a plugin listed in the Claude marketplace on claude.com. Its listing sums up its purpose in one line: "Search, annotate, and get insights on your pathology images." The plugin works by connecting Claude to Concentriq LS, and the listing page offers an "Add to Claude" link.

## What the connection covers

The listing names four kinds of work that Claude can do in Concentriq LS once connected. Claude can search repositories, folders, and cases. It can view images. It can create annotations, and it can read AI analysis results.

These abilities come through tools, which are the named operations that the plugin makes available to Claude. Annotation is a clear example, with four tools devoted to it:

- `create_annotations`
- `delete_annotations`
- `get_annotation`
- `list_annotations`

The set includes a tool for deleting annotations as well as one for creating them, although the listing's short description mentions only creation. Three of the four names use the plural, while `get_annotation` is singular.

## Whose permissions apply

Access through the plugin follows the person using it. In the listing's words, "It respects your existing Concentriq permissions, and Claude only works with images you already have access to." A user who asks Claude to view or annotate a pathology image through the plugin is therefore limited to images that the user's Concentriq permissions already cover.